**Flashcards: C# type and field names for Claude Managed Agents (beta)**

Cover each answer and recall it before reading on.

**Card 1.** Where are the Managed Agents methods on the C# client, and who sets the beta header?
*Answer:* They are under `client.Beta`. The methods add the header, so application code leaves it alone.

**Card 2.** How does `client.Beta.Agents.Create` learn which model to use?
*Answer:* Through a configuration object that carries the model ID:

```csharp
Model = new BetaManagedAgentsModelConfigParams { ID = "claude-opus-5-6" },
```

**Card 3.** Which fields of that same call take the system prompt and the tools?
*Answer:* `System` takes the prompt, and `Tools` takes the list of tools.

**Card 4.** A file has been uploaded and its metadata is in `meta`. What makes it available inside a session?
*Answer:* A file resource passed to `client.Beta.Sessions.Create`, which mounts it:

```csharp
Resources = [new BetaManagedAgentsFileResourceParams { FileID = meta.ID }],
```

**Card 5.** What are the two fields of a budget's `MaxListCost`?
*Answer:* `Amount` and `Currency`.

**Card 6.** How much is `Amount = "500"` with `Currency = "USD"`?
*Answer:* Five dollars. The value is a quoted string in cents, which makes `"2500"` equal to $25.00.

**Card 7.** What URL shows the trace of a session?
*Answer:* `https://platform.claude.com/workspaces/default/agents/sessions/{session.ID}`, usually printed with `Console.WriteLine` right after creation.

**Card 8.** When must that URL change?
*Answer:* When the API key is not in the Default workspace. The workspace ID then replaces `default`.